**TypeScript: what do I need so a slow tool call doesn't block Claude?**

Use async tools on the Claude Messages API: answer the slow call at once with a `tool_result` marked as running, and send the real result later. You also declare the wait tool, which Claude calls when it has nothing else to do until a result arrives. In the Claude TypeScript SDK the pieces are:

- Client with 10 retries: `new Anthropic({ maxRetries: 10 })`
- Wait tool, as an entry of an `Anthropic.ToolUnion[]`: `{ type: "wait_20261101", name: "wait", max_wait_seconds: 600 }`
- Running state: `status: "running"` on an `Anthropic.ToolResultBlockParam`

The client option is camelCase (`maxRetries`), while the tool field keeps the API's snake_case (`max_wait_seconds`). Extra retries help the loop survive a short API overload while a call is still running.